**A bootstrap response cannot set its own request headers**

A bootstrap server can return many Claude Desktop settings, but it cannot supply the headers the app uses to authenticate to it. Those must be placed through device management or in the local configuration file. In the diagnostic report, the app masks the header values. Choosing header authentication does not alter origin pinning, which works the same here as in device-code mode. The two keys governed by these rules are `bootstrapHeaders` and `bootstrapHeadersHelper`, which make up request-headers mode.